**A partial result instead of a timeout**

Four minutes is all the time a single call to a remote MCP server gets in the Claude app on the web and desktop. A `send_invoices` tool that needs about 10 minutes and tries to finish everything in one go will time out. The tool should stop working while time remains and give Claude a result covering an unfinished job. Stopping before four minutes are up is the first step in splitting long work across several tool calls.